When a Claude Enterprise organization has more Claude Academy enrollments than one page holds (20 by default, up to 1000 with `limit`), a client fetches the rest by passing a token as the `page` query parameter. That token comes from `next_page`, a string or null at the top level of the previous 200 response. The only other top-level field is `data`, the array of enrollments. This is the response shape of the Claude API's beta List Academy Enrollments endpoint, called with an Admin API key carrying `read:academy`. Claude Platform (Claude Console) organizations and organizations with HIPAA readiness enabled cannot use it.